Picture a C# service that starts a Claude Managed Agents (beta) session for each incoming ticket. All it needs at that moment is the stored ID of an agent and of an environment, because an agent is a lasting object that is created once and reused. If those resources must come from code, a setup step creates them and records the IDs. The preferred option keeps their definitions in version-controlled files and syncs them with `ant apply`.